**Q: The Cookbook's Deepgram notebook prints my transcript one sentence per line. I figured that was some sentence-detection feature of Claude or Deepgram. How do I call it?**

There is no such API call behind that view. The Claude Cookbook's Deepgram notebook (published April 10, 2024) does it in plain Python by splitting the transcript string on `"."` and printing each piece with a period added back:

```python
import json

OUTPUT = "transcript.json"

def print_transcript(transcription_file):
    with open(transcription_file) as file:
        data = json.load(file)
        result = data["results"]["channels"][0]["alternatives"][0]["transcript"]
        result = result.split(".")
        for sentence in result:
            print(sentence + ".")

print_transcript(OUTPUT)
```

The `OUTPUT` variable names the Deepgram JSON file to read, which is `transcript.json` by default. Set it to whichever output file you want to see, and make sure that file is already in the content directory before running the cell.